A facilities director at a university, Tom, tends to count only his full-time staff when judging whether renovations can go ahead, and he keeps forgetting the outside crews and the two hires due in spring.

Anthropic's Operations plugin has a capacity-plan skill that widens the view by planning along three dimensions: People, Budget and Time. Tom's blind spot falls under People, which covers four things. It looks at available headcount and skills, then at current allocation and utilization, meaning how much of each person's time is already assigned. It also takes in planned hires and their timeline, and contractor and vendor capacity. When Tom runs `/capacity-plan` for his facilities team, his spring hires and outside crews belong in the plan alongside his current staff.